**Second pause on the same report. My `messages` already ends with an assistant entry from the first resume. Where do the newly finished blocks go?**

Put them into that existing entry. Under Resumable Messages (Claude API beta, header `resumption-2026-10-08`), several requests produce one assistant turn, so a single `assistant` message at the end of `messages` gathers the complete blocks from every response of that turn. For the second resume, and any later one, add the latest response's `content` to the same message instead of creating another. Then set `resumption.token` to the token of that latest response, from its `stop_details.resumption`, not the token that you used the previous time. If the first response finished two blocks and the second finished one, the next request has one `assistant` message with three blocks.